**Scheduling question: should I budget extra time for a very large Claude batch that uses `web_search`?**

Yes, leave some slack. In Claude's Message Batches API, the batch worker throttles the `web_search` server tool for each organization. The purpose is protective: batch processing is highly concurrent, and the throttle keeps it from exhausting your organization's web-search rate limit. The side effect is that very large web-search batches might take longer to complete.

No code change is needed on your end. Throttled requests are retried by the batch automatically, so there is nothing for you to catch or resubmit because of the throttle. Poll the batch's `processing_status` until it reads `ended`, then retrieve the results.